# Troubleshooting: WebFetch fails or returns an older copy in Claude Code

WebFetch is the Claude Code tool that downloads web pages. Three environment variables govern its timing, all in milliseconds.

**The fetch fails with a message such as `No data for 30s`.** The silence limit was reached: WebFetch waited too long without receiving any data. `CLAUDE_CODE_WEBFETCH_SILENCE_MS` (v2.1.333 or later) sets that maximum, and its default is `30000` on v2.1.336 or later. You can raise it, or turn it off with `0`. Neither `0` nor a value above `60000` guarantees a longer wait, because a fetch can still time out after 60 seconds with no data.

**A slow server does not connect in time.** WebFetch has a 10-second connection limit. On v2.1.359 or later, giving `CLAUDE_CODE_WEBFETCH_SILENCE_MS` a value removes it.

**The fetch fails with a deadline error.** The download, counting any redirects it followed, did not finish within the overall bound. `CLAUDE_CODE_WEBFETCH_DEADLINE_MS` (v2.1.268 or later) defaults to `300000`, five minutes, and `0` removes the limit. Write plain digits, since a decimal or any other spelling keeps the default.

**A page that just changed comes back unchanged.** WebFetch keeps each fetched page cached for 15 minutes by default (`900000`). Lower `CLAUDE_CODE_WEBFETCH_CACHE_TTL_MS` to shorten that. Setting it to `0` does not turn caching off: `0`, decimals and other spellings all keep the default. The value is read once per launch, so an edit in a settings `env` block waits for the next launch of `claude`.

```bash
export CLAUDE_CODE_WEBFETCH_SILENCE_MS="60000"
export CLAUDE_CODE_WEBFETCH_DEADLINE_MS="600000"
export CLAUDE_CODE_WEBFETCH_CACHE_TTL_MS="60000"
claude
```

This launch tolerates a minute of silence, allows ten minutes per download, and caches each page for one minute.